# One timeline, two readings: significance tags in the litigation-legal chronology skill

A single event means different things to a lawyer proving a claim and to a lawyer disproving it. The chronology skill in Anthropic's litigation-legal plugin (anthropics/claude-for-legal) handles this by keeping the timeline side-neutral and changing only how its three tags, 🔴, 🟡 and ⚪, are assigned.

**Reading for the plaintiff (offensive framing).** A 🔴 goes on an event that does one of three jobs. It establishes an element of the claim, namely liability, causation, damages or notice; it closes a gap that the defense will try to open; or it starts a statute-of-limitations clock in the plaintiff's favor. A 🟡 goes on an event that helps the claim but is open to impeachment. A ⚪ is background context.

**Reading for the defense (defensive framing).** Here a 🔴 marks an event that breaks an element of the claim, as with a failure of causation, notice or reliance. It also marks an event that opens a statute-of-limitations or jurisdictional defense, or one that supports an affirmative defense: release, waiver, assumption of risk or comparative fault. A 🟡 marks an event that undermines the plaintiff's narrative, and ⚪ again means background.

**How the side is chosen.** The skill reads `## Side` in the practice profile, along with the per-matter posture if the matter overrides that default. For a practice whose side is "both" or "varies," the user is asked, for each chronology, which framing to apply. The choice is recorded at the top of the output:

```
Significance tags applied from [plaintiff / defense] perspective.
```

A Statement of Facts variant follows the side default unless the user specifies a different one.